OpenTelemetry tracing on Claude Platform, a stable feature of the Claude API and the Anthropic SDK, supports 20 models:

- Fable: `claude-fable-5-2`, `claude-fable-5-1`, `claude-fable-5`
- Mythos: `claude-mythos-5-2`, `claude-mythos-5-1`, `claude-mythos-5`, `claude-mythos-preview`
- Opus: `claude-opus-5-6`, `claude-opus-5-5`, `claude-opus-5`, `claude-opus-4-8`, `claude-opus-4-7`, `claude-opus-4-6`, `claude-opus-4-5-20251101`
- Sonnet: `claude-sonnet-5-6`, `claude-sonnet-5-5`, `claude-sonnet-5`, `claude-sonnet-4-6`
- Haiku: `claude-haiku-5-5`, `claude-haiku-4-5-20251001`

The feature traces Messages API requests, tool uses, and Managed Agents sessions.